**Choosing a thinking type a model accepts**

The Claude API offers four thinking configurations. Letting the model judge whether and how much to think is `adaptive`, and setting `budget_tokens` yourself for extended thinking is `enabled`. Switching thinking off is `disabled`, while switching it off and receiving any short progress updates between tool calls as thinking blocks is `between_tools`. To see which of these a given model accepts, read `capabilities.thinking.types` in the beta `GET /v1/models` response.